**Q: Does the Python MCP tutorial client only accept a path to a server script?**

No. The Python client from the Model Context Protocol (MCP) tutorial takes any command that starts a stdio server, along with that command's arguments. Everything you type after `client.py` is handed over as the server command:

```python
await client.connect_to_server(sys.argv[1:])
```

The client launches that server itself as a subprocess, so you don't have to start it separately. A `uv` command for a Python server and a `node` command for a Node.js server are both valid examples. As soon as the connection is open, the client lists the tools that the server makes available.